**New to this: for the EFS storage smoke test on Claude Platform, can I fire requests with whatever API key is in my shell?**

Only if that credential belongs to the workspace you're testing. On Claude Platform, test requests that confirm Enterprise Frontier Safeguards (EFS, in beta) customer-owned storage, meaning your own bucket holding the workspace's Sealed Safety Data, must use a credential for that specific workspace. Keep the test content free of sensitive data, too, because the data might still go to Anthropic-managed storage until the change settles.

You may see Messages API requests to the workspace fail with HTTP 503 and the code `storage_not_ready`. When that happens, wait a minute and send the request again.